Environment operations in Claude Managed Agents (beta) face the strictest rate limiting of any Managed Agents endpoint group. Creates, retrieves, updates and every other Environment call draw on a single allowance of 60 requests per minute for the organization. A second restriction sits on top: no more than 5 concurrent. The groups covering Agents, Sessions and Vaults allow 300 or 600 requests per minute and have no concurrency maximum listed.